**One setting whose origin is an array**

Code that reads where a Claude Tag Slack workspace's settings come from has two shapes to handle. For `enabled`, `environment_id`, `guest_policy`, `model` and `reply_mode`, the example response shows a single object like this:

```json
{
  "slack_channel_id": "slack_channel_id",
  "type": "slack_channel"
}
```

For `instructions`, it shows an array holding objects of that same form. These per-setting entries make up the `sources` object returned by Get Slack Workspace, the beta Claude API endpoint at `GET /v1/organizations/claude_tag/slack_workspaces/{id}`.